`<name>.before.<ext>` and `<name>.<ext>` form a before/after snapshot pair in an eval built with `/claude-api build-eval` for a Claude-powered app. Each edited file gets one pair, dropped into the directory of a non-baseline variant such as `v1`. The `.before` file is the before snapshot, and the plain name is the after snapshot. Without these pairs, the eval report has no cumulative diff versus baseline.